A developer building a system that creates Zoom meetings at scale needs guidance on REST calls, on event handling and on access tokens. Within the partner-built Zoom plugin for Claude, those needs map to separate skills: oauth covers auth and the token broker, webhooks covers events, and rest-api serves as the primary skill. Deeper implementation detail sits in the reference file `distributed-meeting-fallback-architecture.md`. The use case that ties these four together is called High-Volume Meeting Platform.